**Q: How can I tell whether our EFS application will extend to the app our customers use, and not only to our staff?**

Ask whether people outside your company prompt the model and get open-ended responses. If they do, the app is what Anthropic calls a promptable offering. An application for Enterprise Frontier Safeguards (EFS, in beta) in the Verification Portal covers your internal use either way, and the app's coverage turns on that test:

* **Not a promptable offering:** the application covers the app, and you set up EFS with one user profile for the whole application.
* **Promptable offering:** the application doesn't cover it. Each customer then applies for EFS or for Legacy zero data retention, unless Anthropic lets you check eligibility yourself.